**I'm new to this and would rather be walked through making a Claude Code plugin than piece it together myself. Is there a command for that, and how do I type it?**

The plugin-dev toolkit in Anthropic's `claude-plugins-official` repository has one: `/plugin-dev:create-plugin`. It is an end-to-end guided workflow for creating a Claude Code plugin from scratch, similar to the feature-dev workflow. A description after the command is optional, so you can run it bare or tell it what you want to build:

```bash
/plugin-dev:create-plugin [optional description]

# Examples:
/plugin-dev:create-plugin
/plugin-dev:create-plugin A plugin for managing database migrations
```

The workflow takes a plugin from concept to completion in eight phases.